A greenhouse-automation company wants Claude Opus 5.5 to answer growers' questions quickly. Its two-person infrastructure team has one condition: access and invoices should live in Google Cloud, where the team already handles them for everything else.

Claude Models on Google Cloud (Anthropic managed), launched on October 22, 2026, fits that condition. The responsibilities divide as follows:

- Anthropic operates the Claude API.
- The developer reaches it through the company's Google Cloud project.
- Google Cloud IAM controls who has access.
- Google Cloud Marketplace handles billing.

The speed goal is served by fast mode, Claude's faster-output option, which was available for Claude Opus 5.5 on this platform from October 22, 2026. When setting up, the team should check the full name: Claude Models on Google Cloud (Google managed) is a separate offering from the Anthropic managed one.